# House style rules for Claude API calls in our Ruby codebase

These rules apply to all code that uses the Anthropic Ruby SDK. Reviewers may cite them by number.

**Rule 1. Write a cached system prompt as a text block, with the marker on the last block.** Prompt caching is requested with a `cache_control` key beside `type` and `text`, inside the `system_:` array. When the array has several blocks, the final one carries the marker.

```ruby
client.messages.create(
  model: :"claude-opus-5-6",
  max_tokens: 16000,
  system_: [{ type: "text", text: long_system_prompt, cache_control: { type: "ephemeral" } }],
  messages: messages
)
```

**Rule 2. Spell out task budgets in full.** A task budget is a beta feature named `task-budgets-2026-03-13`. It is expressed as `output_config: { task_budget: { type: :tokens, total: 64_000 } }` and sent on `client.beta.messages.create` together with `max_tokens`, `tools` and `messages`. The unit is the Symbol `:tokens`.

**Rule 3. Any call with `betas:` starts with `client.beta`.** The argument has no validity on the non-beta path. For Rule 2 it reads `betas: ["task-budgets-2026-03-13"]`.

**Rule 4. One fallback state per conversation.** On providers without server-side refusal fallbacks, the SDK retries refused requests itself, using `Anthropic::BetaRefusalFallbackMiddleware` on the client and an `Anthropic::BetaFallbackState` object on the calls. Build that object when a conversation opens and reuse it for the conversation's every `client.beta.messages` call. A single global state breaks this rule, and so does a fresh state per call.

```ruby
state = Anthropic::BetaFallbackState.new   # when the conversation opens

client.beta.messages.create(
  model: provider_model_id,
  max_tokens: 16000,
  messages: history,
  request_options: { fallback_state: state }
)
```